An operations manager at a design studio is picking which Code w/ Claude 2026 sessions deserve his limited time. He has no wish to spend it on the fine detail of a single capability. What he wants is a wide, hands-on view of how Claude could sit underneath the daily running of a company.

"Running every layer of two businesses with Claude Code" fits that goal. The session is described as "Not a deep dive on one feature; practical look at Claude as operating system." Its breadth comes from the ground it covers: Claude Code used for scoping, proposals, agentic products, security scans, newsletters, market research and pushing code to production, across two businesses. A colleague hoping for close study of one Claude Code feature should know that this session, by its own description, does not set out to provide that.